Some AI tasks take more compute yet deliver outsized returns, on the condition that they are done well. Detailed document analysis is one such task, multi-step research synthesis is another, and complex code generation is a third. The claim about these three comes from the 2026 State of AI Agents Report, in its discussion of findings from Anthropic's 2025 Economic Index.